**Deploying the KYC Screener template**

The KYC Screener managed-agent template in Anthropic's `anthropics/financial-services` repository is deployed from its own directory, `managed-agent-cookbooks/kyc-screener`. Two environment variables are exported first, `ANTHROPIC_API_KEY` and `SCREENING_MCP_URL`. The repository's deploy script is then run with the template's slug, `kyc-screener`, as its argument:

```bash
export ANTHROPIC_API_KEY=sk-ant-...
export SCREENING_MCP_URL=...
../../scripts/deploy-managed-agent.sh kyc-screener
```